Troubleshooting a refused Claude API token exchange from Azure has an order. Start in the Claude Console, since the opaque `401` `authentication_error` says only `Authentication failed`. After reading why the request was denied, decode the Microsoft Entra token and check its issuer, its lifetime, its audience and its claim names, the four most common Azure-side sources of Workload Identity Federation failures. The Console screen with the deny reason is the authentication history page: `https://platform.claude.com/keys/workload-identity?tab=history`.